The Claude-powered help assistant for a payroll product improves on every eval topic except one: exporting reports. The developer has added clear, correct instructions for that feature again and again, and its score stays flat. He rules out the grader because the eval was checked before iteration began.

That check does not settle it. The `/claude-api hillclimb` workflow proves the eval trustworthy at the start, but mid-run grader drift can still affect it. A rubric may be subtly wrong for one feature, or a canonical answer (the reference response a case is graded against) may have gone stale.

Neither problem shows up as an implausible score jump. The symptom is the one he has: a feature that won't move no matter what content is added. Once the bucket has resisted three rounds of correct-looking content, he re-reads its rubric before writing more.